# Questions and answers: Claude Code 2.1.333 for everyday users

These answers cover additions in Claude Code 2.1.333, released November 30, 2026.

**Can `/code-review` follow my team's review rules?**
Yes. The release added REVIEW.md support, so local reviews follow the REVIEW.md at the root of the repository's default branch. Both conditions matter: the file is the root one, and the branch is the default one.

**Does stopping one agent end a whole workflow?**
It does not have to. Claude gained the ability to stop a single running agent of a workflow while the other agents carry on.

**How do I remove the "Try …" examples from the empty prompt?**
Use the "Example prompts" switch that was added to `/plugin`. Mods, which are plugin extensions, also gained a `Placeholder` render site for setting that dim example line, along with an `Ask` render site for drawing an explanation above a tool's permission prompt.

**I turned on `claudeCode.newLook` in VS Code and nothing changed. Why?**
The setting, which lets you try a new look for the panel, applies after a reload.

**What do I do with a held message from another session?**
In VS Code, the release added Deny, Deliver and Always deliver buttons for it. Claude Code also began showing a notice when a held message expires unanswered.